# Knowing when a paginated listing is over in the Anthropic Java SDK

Every program that lists Claude API message batches needs a reliable end condition. The Anthropic Java SDK reads paginated results either item by item across all pages, through `autoPager()`, or a page at a time, through `items()`, `hasNextPage()` and `nextPage()`. The end signal depends on the approach.

With synchronous auto-pagination, extra pages are fetched as needed and the iteration simply terminates after the final item.

With manual pagination, the application owns the decision. It reads the current page, asks whether another exists, and requests it when ready:

```java
BatchListPage page = client.messages().batches().list();
while (true) {
    for (MessageBatch batch : page.items()) {
        IO.println(batch);
    }
    if (!page.hasNextPage()) {
        break;
    }
    page = page.nextPage();
}
IO.println("Done");
```

With asynchronous auto-pagination, the end arrives as a callback. An `AsyncStreamResponse.Handler` takes each batch in `onNext` and hears about both completion and failure in `onComplete`:

```java
CompletableFuture<BatchListPageAsync> pageFuture = client.async().messages().batches().list();

pageFuture.thenAccept(page -> page.autoPager().subscribe(new AsyncStreamResponse.Handler<>() {
    @Override
    public void onNext(MessageBatch batch) {
        IO.println(batch);
    }

    @Override
    public void onComplete(Optional<Throwable> error) {
        if (error.isPresent()) {
            throw new RuntimeException(error.get());
        }
        IO.println("Done");
    }
}));
```

A call to `onComplete` alone does not prove success. Only an empty `Optional` means that all items were delivered, and a present value carries the `Throwable` that stopped the listing.